**One email address for two Anthropic accounts**

Someone who already has a Claude plan and now wants to call the Claude API does not need a second email address to do so. The address in use for the plan (free, Pro, Max, Team, or Enterprise) can also be the address for API access. The result is two accounts that run independently under one email: a Claude account for the plan and a Claude Console account for the API.